Wen, a data analyst, signed in to Claude Code with her own claude.ai account months ago. Her employer has since handed her a token for the company proxy, and she can't tell which identity her sessions use.

Claude Code's authentication methods include credential variables (`ANTHROPIC_AUTH_TOKEN` and `ANTHROPIC_API_KEY`), the `apiKeyHelper` setting, and OAuth login. The company proxy is an LLM gateway, and while a gateway credential is active, Claude Code uses it in place of a personal claude.ai login.

Wen can run `/status` to check. An `Auth token` or `API key` line naming either variable or an `apiKeyHelper` shows that the gateway credential is active. If `Login method` names a claude.ai account and no other line shows the gateway credential, she still has to set it. In interactive sessions, `ANTHROPIC_API_KEY` needs a one-time approval. A declined key stays ignored until she enables `Use custom API key` in `/config`.